Take a workload on Claude Models on Google Cloud (Anthropic managed) that peaks at 300,000 input tokens per minute, of which 200,000 are read from the cache. In the Claude Console's **Request higher limits** form, the **Input** value to enter is 100,000: the per-minute peak, with cache reads removed, and never a day's total. The subtraction reflects that on most models cache-read tokens aren't counted toward input-token limits, a behavior known as cache-aware ITPM.